**Read and write versus Read-only: GitHub Actions runs in Claude Tag**

**Read and write** is the repository level that lets Claude Tag, working in a channel as the Claude GitHub App, manage GitHub Actions runs. At this level Claude can read workflow runs, jobs, logs, and artifacts, which lets it follow a pull request's CI and report the result. It can also re-run a run or its failed jobs, cancel a run in progress, dispatch a `workflow_dispatch` workflow, delete runs, logs, or artifacts, and enable or disable a workflow. Under **Read-only**, Claude can read workflow runs but can't change them.